**I assumed `anthropic-version` was the one header I had to think about. What does the Google data controls GET request need?**

For `GET /v1/organizations/providers/google/projects/{project_number}/data_controls` in the Claude API, the required header is the beta one. This endpoint, Get Google-Managed Project Data Controls, is in beta, so every request must carry this value:

```
anthropic-beta: google-managed-data-controls-2026-09-01
```

The `anthropic-version` header is optional here. With the beta value in place, the call returns a Google Cloud project's encryption keys and storage buckets for Claude on Google Cloud's Agent Platform, as long as your organization has proved that it owns the project.